**Q: I picked Research Only in the clinical-trial-protocol-skill but now want the whole protocol. I have to start over from Step 0, don't I?**

You don't. After the clinical-trial-protocol-skill (anthropics/life-sciences repository) generates its research summary, it displays a completion message reporting the number of similar trials found, the recommended pathway, the number of FDA guidance documents identified and the recommended study design. It then offers two choices: continue with full protocol generation (steps 2-5), or exit and review the research summary. Continuing sets `execution_mode = "full_protocol"` and starts the full workflow from Step 2, since Steps 0 and 1 are already complete. Exiting displays "✓ Research summary saved. Restart the skill anytime to continue with protocol generation."